`image` blocks count toward the Claude API's 20-image threshold wherever they appear in a request. Above that threshold, a stricter dimension limit applies to each image. The tally includes pictures in the newest turn, pictures resent from earlier conversation turns, and pictures nested inside `tool_result` content, such as screenshots returned to the computer use tool. Two platforms count more: on Amazon Bedrock and on Claude Models on Google Cloud (Google managed), document blocks such as PDFs are added to the total as well.